`oak-curriculum-principles` is a component of the Oak National Academy plugin for Claude that applies Oak National Academy's six curriculum principles. Those principles are: knowledge and vocabulary rich, sequenced and coherent, evidence-informed, flexible, diverse, and accessible. The component's description in the Claude marketplace lists all six and says it applies them in tasks that include designing and writing.